A design agency's in-house feedback tool worked so well that the agency now wants to sell it. Its OAuth app for Sign in with Claude (in beta) is limited to members of the agency's Claude Console organization. Opening it carries a risk: members can lose the ability to sign in until Anthropic approves the app.

The developer goes to **Who can link** on the **Settings** tab and picks whichever option is available. **Any Claude user** is offered if Anthropic has approved the app, and it requires the homepage to be on a proven domain, one whose control the organization has proven through DNS. If the app hasn't been approved, the choice is **Test users only**. In that case he adds up to 10 members under **Test users** before saving, so those people keep access, and then publishes the app for review.